**Container expiration and checkpointing in the code execution tool**

A code execution container, the sandbox used by the Claude API code execution tool, expires 30 days after creation. Checkpointing happens much sooner: after about 5 minutes of inactivity, the container is checkpointed. A checkpointed container remains usable, because sending a request with its ID inside the 30-day window restores it. The ID is passed in the top-level `container` request parameter.